A person using Claude on the web, on a phone or in Cowork may want to work on a tinydot site without the tinydot folder being on that computer. For this case, sites are made and changed through the tinydot connector. The Tinydot plugin assigns that job to its `tinydot-sites` skill.